**I do internal chargebacks for our Claude Enterprise account. There seem to be two kinds of tag report. How do I pick?**

Ask whether any billable work happens outside claude.ai projects. If departments or clients have work in standalone chats or in Claude Code and Cowork sessions, use a Usage and Cost Analytics API report that includes chat and session tags, the labels that members put on work outside projects. The same kind of report suits a second job: finding the people whose usage isn't assigned to any department.

When you want only project tags counted, choose a report by project tag instead. The reports with chat and session tags are in beta for eligible Claude Enterprise organizations.